**`get_transcript(transcription_file)`**

`get_transcript` is a Python helper in the Claude Cookbook notebook on Deepgram transcription and interview questions (April 10, 2024). It takes the path of the JSON file that Deepgram's transcription produced, parses it with `json.load`, and returns the plain transcript text. That text sits under `results`, then the first entry of `channels`, then the first entry of `alternatives`, in the `transcript` key.

```python
import json

def get_transcript(transcription_file):
    with open(transcription_file) as file:
        data = json.load(file)
        result = data["results"]["channels"][0]["alternatives"][0]["transcript"]
        return result
```